# Troubleshooting "View effective role" in Claude Enterprise

"View effective role" shows the combined capabilities, admin permissions, and connectors that a member of a Claude Enterprise organization receives from custom roles, which are permission sets assigned to groups. You open it from the "⋮" menu on a row in Organization settings > Members or Organization settings > Groups.

**Symptom: the option is missing for a member.**
Two conditions must both hold. The member's role must be set to "Custom," and the member must have at least one custom role assigned through a group. For a member with a built-in role (User, Admin, Owner, or Primary Owner), permissions come straight from that role, so there is nothing to compute and the option does not appear.

**Symptom: a group's role grants Billing access, but one member never received it.**
Check that member's role. Admin permissions, which give access to administrative areas such as billing or privacy without Owner status, apply only to members set to "Custom." A member with the User or Admin role keeps only what that built-in role grants, whatever the Permissions tab of the group's custom role says. The same is true for Owners and Primary Owners.

**Symptom: it is unclear why a member can use a connector such as Slack.**
Open the Connectors tab. It lists each connector's effective permission level together with the role that grants it.

**Symptom: nothing in the view can be changed.**
That is expected, because the view is read-only. To change what the member can do, edit the roles assigned to the member's groups under Organization settings > Roles. Role changes may take up to 15 minutes to take effect, and members may need to refresh their browser. The edit affects every member in the groups assigned to that role.